**Q: About to `go install` Anthropic's `ant` CLI. Any follow-up step?**

Possibly one: a `PATH` update. Go writes the `ant` binary into `$(go env GOPATH)/bin`, so check whether that directory is already part of your `PATH`. If it is, you have nothing more to do for the install. If it isn't, append it. Here is the full sequence, where the first command needs Go 1.26.11 or later:

```bash
go install github.com/anthropics/anthropic-cli/v2/cmd/ant@latest
export PATH="$PATH:$(go env GOPATH)/bin"
```

The second line keeps your existing `PATH` entries and adds Go's binary directory at the end, which lets the shell locate `ant` when you run a command such as `ant auth login`.